A grant-proposal editor gets most of a long draft from Claude before the turn stops in the middle of a paragraph. No usable token is available. The developer adds "please continue" as a new message, then notices that Claude seems unaware of the half-written paragraph.

This behavior is expected with Resumable Messages, the Claude Platform beta enabled by the header `resumption-2026-10-08`. When no resumption token can be used, asking Claude to continue means preparing the turn and then sending a `user` message after the complete blocks. The incomplete block isn't visible to Claude by default. To show it, the developer copies its text into a `text` block placed at the end of the `assistant` message, and follows that with the `user` message.

Copying the text is the last preparation step. The earlier ones supply `tool_result` blocks and remove leftover tool-related blocks.